**Where's the base config in commerce-agents, and what picks the turn loop?**

Both are in `config.py`, a module of `commerce_common`, the package of mechanisms shared by the shopping and merchant agents in Anthropic's GitHub repository anthropics/commerce-agents. The base configuration class is `BaseAgentConfig`. It covers seven areas: identity, models, budgets, capabilities, memory, caps and long sessions. The second item you asked about is `append_only_history`, which sits in the same module and picks the turn loop from the model. In other words, the model determines which turn loop runs, and `append_only_history` is where that choice is made.